**`gateway.yaml.example` in the Claude apps gateway AWS bundle**

`gateway.yaml.example` is the configuration template shipped in `examples/gateway/aws`, the Claude apps gateway example bundle in the `anthropics/claude-code` GitHub repository. The optional keys are included in it, commented out. To use it, copy it to `gateway.yaml` and replace every `REPLACE_ME` placeholder. Do this before building, because the bundle's `Dockerfile` copies the filled-in `gateway.yaml` into the runtime image. The bundle is a working example, not a supported production deployment.